**Adding a site-specific rule to moderation with Claude**

Suppose a website wants to stop minors from creating content, and its moderation list, with entries such as "Privacy" and "Violent Crimes", has nothing for that concern. The site can introduce a category of its own, for instance "Underage Posting". This works because the unsafe categories used in content moderation with Claude are customizable, so each application shapes them around its own requirements.